The property manager funding a Claude-powered maintenance-request sorter asks to see results on day one, when only the unmodified app has been scored. The developer builds the report, finds no overview page and suspects a broken install.

Nothing is wrong. In eval hill-climbing, the report builder, full or lite, can be run on the flow directory right after the baseline run. With a single variant on disk, meaning just `baseline/` or no `_state.json` yet, the full viewer shows only the Evals and Transcripts tabs. The Summary tab hides itself until a second variant exists to compare. The developer can show the manager those two tabs today, and Summary will appear once the first round's variant has been run and the report is built again.